**Claude Console sign-in on profiles that select the Claude API**

On a Claude Desktop device whose managed profile selects the Claude API, **Sign in with Claude Console** isn't limited merely because the profile carries an organization restriction for standard sign-in. That restriction is the `forceLoginOrgUUID` key, set to a Claude organization's ID. It covers standard Claude Desktop sign-in, but under such a profile it isn't enough by itself to confine Claude Console sign-in to the organization.